A developer's client connects to many third-party Model Context Protocol (MCP) servers. Whenever it sees a 404, it concludes that the server is an old one with no modern endpoint. One up-to-date server keeps getting misclassified because it lacks a method the client called.

The status code alone cannot settle this. On the Streamable HTTP transport, revision 2026-07-28, a server that does not implement the requested RPC method MUST respond with `404 Not Found` together with a JSON-RPC error whose code is `-32601` (`Method not found`). A legacy HTTP+SSE server, using the transport from protocol version 2024-11-05, can also return `404` when it does not host the modern MCP endpoint.

The JSON-RPC error body tells the two apart. The client should parse the 404's body, and code `-32601` there means the method is missing rather than the endpoint.